Getting an Anthropic program to apply to an end customer's traffic on your Claude API platform takes work from both sides. Your part is to create an enrollment link for the customer's user profile, which identifies their requests, and to give them that link. On some cloud platforms, your cloud accounts need linking too. The customer's part is to tie the profile to their own Anthropic organization. They do this in Anthropic's Verification Portal (`portal.anthropic.com`), the same place organizations submit program applications.